**Q: I hate typing in every ingredient. If I use Levels through Claude, do I have to work out the macros myself?**

You don't. With the Levels connector, you describe a meal in the Claude chat, and Levels identifies the foods and macros. The identification is credited to Levels, the service that connects your continuous glucose monitor, food logs and lab results. There is also a second route for meals you have eaten before: you can log a past meal again item for item, so a repeated breakfast does not need a fresh description. Both options are part of the connector's logging features, which also let you manage saved foods and recipes from the chat.